# Questions and answers on names and shapes in the beta Messages API

These questions cover identifiers from the Claude platform's beta Messages API reference.

**Which endpoint counts tokens?**
`POST /v1/messages/count_tokens` counts the number of tokens in a Message.

**How do `BetaBashCodeExecutionOutputBlock` and `BetaBashCodeExecutionOutputBlockParam` compare?**
The second is the parameter counterpart of the first. Each holds a string `file_id` along with `type: "bash_code_execution_output"`, and those are their only two fields.

**What types belong to the browser `close_tab` tool?**
Three types carry its name. `BetaBrowserCloseTabInput` describes the input, whose one field is the string `tab_id` of the tab to close. `BetaBrowserCloseTabToolUseBlock` describes the tool call. `BetaBrowserCloseTabConfig` holds the tool's config overrides.

**Do other browser tools have config objects too?**
Yes. Overrides for `double_click` go in `BetaBrowserDoubleClickConfig`, and overrides for `file_upload` go in `BetaBrowserFileUploadConfig`.

**Which fields appear on a browser tool use block?**
`BetaBrowserCloseTabToolUseBlock` and `BetaBrowserDoubleClickToolUseBlock` both have six:

- `type`, which is `"tool_use"`
- `id`, a string
- `input`, the tool's own input object
- `name`, which is `"close_tab"` for the first block and `"double_click"` for the second
- `toolset_name`, which is `"browser"`
- `caller`, which is optional

**What may the `id` of such a block contain?**
It has to match `^[a-zA-Z0-9_-]+$`, so it is one or more characters drawn from letters, digits, the underscore and the hyphen.